**Q: I put an `mcpServers` block in `settings.json` on our self-hosted runner host and it did nothing. I want to push org servers without blocking everything else.**

`settings.json` isn't where MCP servers are defined in Claude Code; the settings schema has no top-level `mcpServers` field. For your goal, use the `managedMcpServers` key in managed settings on the runner host. It supplies HTTP and SSE servers and doesn't take exclusive control, so servers from other sources keep loading. That sets it apart from the enterprise `managed-mcp.json` file, whose presence makes Claude Code skip most servers the control plane delivers.

`managedMcpServers` needs Claude Code v2.1.259 or later. Self-hosted environments themselves are in public beta on Team and Enterprise plans.